**How to Get a First Render from the Orshot Connector in Claude**

Orshot generates images, PDFs and videos from templates, and its connector lets Claude operate it. Orshot's listing in the Claude marketplace says that getting started takes a minute.

1. **Connect.** Add the Orshot connector to Claude.
2. **Authorize.** Grant access with your Orshot account. The account comes with 100 free credits every month, and no credit card is needed. Orshot states that each action happens in your own Orshot workspace and is isolated to your account via OAuth, an authorization standard.
3. **Make a first request.** Ask Claude to list your templates or to render your first image.

What you do next depends on whether you want a design of your own.

If you have nothing designed yet, use a ready-made utility template, which requires no design work. The choices include tweet screenshots, website captures, bar and comparison charts, app store screenshots, phone mockups and background removal, among others.

If you want a custom layout, give Claude a brief, meaning a description of what the design should be. Claude can create an Orshot studio template from that brief and then refine it, with interactive inline previews along the way.

Once a template exists, supply your data and ask for a render. Claude can render any template with your data. Orshot's examples are OG images (the preview images shown with shared links), ad creatives, certificates, invoices, carousels and reels.